A data analyst, Noor, lets an agent tidy her notebooks and wants a before-and-after view of each change. So far she has been copying every notebook by hand ahead of a run.

With the TypeScript Agent SDK, the `NotebookEdit` tool's result already holds both versions. `NotebookEditOutput` puts the original file contents in `original_file` and the updated contents in `updated_file`, next to `notebook_path`, `new_source`, `cell_type`, `language` and `edit_mode`. Four fields are optional: `old_source`, `old_cell_type`, `cell_id` and `error`. The two cell-type fields differ: `cell_type` is `"code"` or `"markdown"`, while `old_cell_type` can also be `"raw"`.

```typescript
type NotebookEditOutput = {
  new_source: string;
  old_source?: string;
  old_cell_type?: "code" | "markdown" | "raw";
  cell_id?: string;
  cell_type: "code" | "markdown";
  language: string;
  edit_mode: string;
  error?: string;
  notebook_path: string;
  original_file: string;
  updated_file: string;
};
```